A writing tool shows a dropdown of Claude models, grouped by family so that all the Opus versions sit together. The grouping comes from a regular expression that picks words out of model IDs, and the developer worries that it will misfile a model whose ID has a new shape.

The Claude Platform Models API returns the family itself. Since October 1, 2026, `GET /v1/models` and `GET /v1/models/{model_id}` include a `line` field that holds the model line each model belongs to. Claude Opus 4.5 and Claude Opus 4.6, for example, both report `opus`. The field exists for grouping models without parsing their IDs, so the regular expression can go.

One case needs handling: `line` is `null` for a model that belongs to no line. The dropdown could collect such models under a heading like "Other".